**To fetch, edit or remove one workspace member in the Anthropic TypeScript SDK, which ID goes first: workspace or user?**

The user ID goes first. This holds for all three single-member beta methods on `client.beta.organization.workspaces.members`, even though the workspace ID appears earlier in the endpoint path.

```ts
// Path: /v1/organizations/workspaces/{workspace_id}/members/{user_id}
client.beta.organization.workspaces.members.retrieve(userID, { ...params }); // GET
client.beta.organization.workspaces.members.update(userID, { ...params });   // POST
client.beta.organization.workspaces.members.remove(userID, { ...params });   // DELETE
```

Here `client` is your Anthropic SDK client. `retrieve` and `update` both return a `BetaWorkspaceMember`, and `remove` returns a `MemberRemoveResponse`. On the same resource, `add` and `list` behave differently: they address the workspace's member collection and take the workspace ID as their first argument.